**Decision Guide: Does Enterprise Frontier Safeguards Fit a Deployment?**

Enterprise Frontier Safeguards (EFS) is Anthropic's public beta for detecting sophisticated misuse of Claude while the customer keeps inputs and outputs in their own storage. Four checks, based on the terms announced on November 23, 2026, show whether a deployment fits.

**1. Eligibility.** The beta is for eligible enterprise customers and for the organization's internal use only. An organization with HIPAA readiness turned on can't get EFS.

**2. Platform.** EFS is offered on the Claude Platform, Claude Platform on AWS, Amazon Bedrock and Claude on Google Cloud. Anthropic described support in Microsoft Foundry as coming soon.

**3. Workload.** On the Claude Platform, Messages API requests are covered. Data that other features store, such as code execution containers and Files API uploads, falls outside EFS. Work that runs through the Batch API or Claude Managed Agents isn't supported.

**4. Storage.** The customer supplies Amazon S3 or Google Cloud Storage in their own account, and the choice depends on where they use Claude. The cloud provider bills for that storage as usual: reads, writes and key operations, plus any applicable network transfer.

Amazon Bedrock customers have one further point to plan for. There, EFS is live only once the customer connects their own Amazon S3 bucket. Before that connection is made, Bedrock stores copies of prompts and responses in storage that AWS manages.